A small theater's stage manager is changing crews between shows. One technician should now be able to text the assistant on her Mac, another has left, and she no longer remembers who is approved.

Three commands in the iMessage channel plugin for Claude Code cover this. A handle is a sender's phone number or Apple ID email, and the allowlist is the set of handles permitted to reach the assistant.

```
/imessage:access
/imessage:access allow friend@icloud.com
/imessage:access remove +15551234567
```

Run alone, `/imessage:access` prints the current state: the policy, the allowlist, pending pairings and enabled groups. That shows her who is approved today. `allow` adds a handle, and it is the primary entry point under the default `allowlist` policy. `remove` takes a handle off the allowlist, which handles the departed technician.